Noah's agent app has a settings panel, but each change to the model or permissions restarts the conversation. With `ClaudeSDKClient` in the Claude Agent SDK for Python, he can change both within the current session.

`set_permission_mode(mode)` switches the session's permission mode, for example to `"acceptEdits"`. `set_model(model)` switches the session's model, and passing `None` returns it to Claude Code's default model. The two settings interact in one case: if the session is in `auto` mode and the newly chosen model doesn't support auto mode, the session changes to `default` mode. Noah's panel has to account for that after a model switch.

```python
from claude_agent_sdk import ClaudeSDKClient


async def apply_settings(client: ClaudeSDKClient, model: str | None):
    await client.set_model(model)  # None resets to Claude Code's default model
    await client.set_permission_mode("acceptEdits")
```